A pet-boarding app adjusts its lead agent for each kennel when a session begins. Testing showed something odd: the lead and the duplicates it spawned followed the kennel-specific adjustments, while the separate feeding-schedule helper carried on unchanged.

That is the defined behavior of multiagent sessions in Claude Managed Agents (beta). The lead is the coordinator, and the agents it may delegate to form its roster. When a session is created with `agent_with_overrides`, the overrides reach the coordinator and any copies it spawns through the `{"type": "self"}` roster entry. They stop there. A roster agent referenced by ID, whether as a string such as `"agent_abc123"` or as `{"type": "agent", "id": ...}`, always runs with its own as-created configuration.

For the kennel app, work that must follow the per-session overrides belongs with the coordinator or its `self` copies, since the feeding helper will never inherit them.